**Data stores and Render's official MCP server**

Render's official MCP server gives AI apps and agents named tools for managing Render infrastructure, and two kinds of data store fall within its reach: Render Postgres and Key Value. It can provision instances of both, meaning that it can set up new ones when asked in natural language.

The tools for the two stores follow a parallel pattern of create, get and list. For Render Postgres they are `create_postgres`, `get_postgres` and `list_postgres_instances`. For Key Value they are `create_key_value`, `get_key_value` and `list_key_value`. The naming differs slightly in the last pair, since only the Postgres listing tool ends in "instances".

Provisioning a database and querying it are separate abilities with separate limits. The server can run SQL against a user's Render Postgres database, and `query_render_postgres` appears among its tools, but the SQL has to be read-only. An agent can therefore create a Postgres instance through the server while its queries through the same server remain limited to reading.

Two further properties bear on database work. The first is scope: the user chooses a workspace, and everything the server does, including provisioning and SQL queries, is scoped to it. The tools `list_workspaces`, `select_workspace` and `get_selected_workspace` handle that selection. The second concerns secrets. According to the server's listing in the Claude marketplace, it is designed so that secrets stay out of the AI app's context, and the listing names connection strings as an example.